A role-based access control (RBAC) group that already exists in an Anthropic organization can be brought under Terraform management with the Anthropic Terraform provider. What identifies the group for this purpose is its ID, which replaces the `<rbac_group_id>` placeholder below:

```shell
terraform import anthropic_beta_rbac_group.example_beta_rbac_group '<rbac_group_id>'
```

Running that `terraform import` command imports the group as an `anthropic_beta_rbac_group` resource.